Boolean search queries are the wrong form of input when running Westlaw Deep Research from Claude. A request should be phrased as an ordinary question, such as asking how Texas law differs from California law on executive non-competes. The reason, as the README of the CoCounsel Legal plugin puts it, is that "the tool expects natural language."